A founder planning a new app is tempted to leave security work until after launch. Anthropic's 2026 Agentic Coding Trends Report gives a reason to schedule it earlier. It predicts that threat actors will scale their attacks, because agents are a dual-use technology, one that benefits offensive uses as well as defensive ones. To defend against this, the report says, it will become more important for engineers to build in security from the start. Its conclusion is that "The balance favors prepared organizations." Teams that use agentic tools to bake security in from the start will, according to Anthropic, be better positioned to defend against adversaries using the same technology. For the founder, that points to security being part of the first development plan.